An engineering director oversees a very large body of code built up by many teams. She is choosing an AI coding tool and wants to know which one another big software company settled on, and what reason was given for the choice.

According to Anthropic's Salesforce case study, originally published Oct 26 2026, Salesforce made Claude Code the primary AI agent across its engineering organization. The stated reason was Claude Code's ability to reason reliably over the company's enormous codebase.

Two details matter for her comparison. The role covered engineering as a whole, and the word used was "primary." The rationale concerned reliable reasoning over a codebase of great size, which is the condition she faces. The same case study reported that pull requests merged per developer rose 79% over the preceding year. These claims come from Anthropic's account of its customer.